**Q: Anthropic's "cache-aware rate limits" from March 2025 loosened both input and output token limits, right?**

No, only the input side changed. Under the cache-aware rate limits that Anthropic announced on March 13, 2025, tokens read from the prompt cache (context stored and reused between API calls) stopped counting against the Input Tokens Per Minute (ITPM) limit for Claude 3.7 Sonnet on the Anthropic API. Developers could therefore optimize their use of prompt caching to get more throughput out of the ITPM limits they already had. The Output Tokens Per Minute (OTPM) rate limit remained the same. Anthropic described cache-aware ITPM limits as available for Claude 3.7 Sonnet on the Anthropic API.